**Q: What files do I get from a Binder Gauntlet run, and do I lose everything if the session dies halfway?**

The Binder Gauntlet design brief asks Claude to write:

- `designs.csv`, with one row per design
- one model file per design under `models/`
- `report.md`, covering the site, what ran and what a protein scientist should verify before ordering
- the gauntlet's `dossier.md` with its per-design CSV
- its scripts and their logs under `jobs/`

To guard against interruption, the brief asks Claude to save a first complete version of `designs.csv`, `models/` and `report.md` early and keep them current, so that a stopped session still leaves a usable panel. It also asks Claude to batch candidates so that each tool run loads a model once.